The reasoning extraction category of refusal is an exception to the usual retry pattern for Claude Message Batches. Normally, requests that end with the stop reason `refusal` in a batch of asynchronous Messages API calls are collected and sent to another model. Refusals in this category should stay out of that retry list. A different model isn't the fix for them; they need a new prompt.